An administrator whose Claude traffic runs through Amazon Bedrock might open the Claude Console expecting to request and configure Anthropic's safeguards offering there. For Bedrock, that is the wrong place. AWS is the channel both for obtaining access and for completing setup of Enterprise Frontier Safeguards (EFS), which is currently a beta offering on Amazon Bedrock.